**Our secrets tool already synced the new connect token. What's the proper way to restart the MCP tunnel pods?** *Helm, Claude Enterprise, replacing a leaked token. A colleague says I have to rename the Secret first.*

No rename is needed here. On a Helm install where a secrets tool writes the connect token, the existing Secret stays. Have the tool write the new token, and confirm that the Secret really holds it. Then change `tunnel.tokenVersion` in your values to any new value and apply the change, which restarts the pods. Wait until no old pod is left and each new pod is Ready, meaning connected to Anthropic. Make sure the leaked token is never written back to the Secret. Your colleague is describing the procedure for installs where you store the token yourself.